Searching the team wiki for the words in his error, a developer at a comic-book subscription service finds nothing. His message talks about a "reason," while the saved examples all talk about a "comment."

These are the same refusals with different vocabulary. The Security posture page in claude.ai changes its terms for an accepted risk on an automatic control or an information-only control: "attestation" becomes "accepted risk," and "comment" becomes "reason." The confirmation shown before clearing also uses "reason" where it mentions the comment.

He can map his message accordingly. A reason that the page no longer shows for the organization calls for contacting the Anthropic account team, with no retry. A reason that couldn't be loaded calls for a reload and another try. Clearing deletes the reason, and that cannot be undone.